**The `event_start` branch of a Python preview loop**

`event_start` opens a preview on a Claude Managed Agents (beta) stream by naming the type and `id` of the event about to arrive. The Python branch passes `None` as the prior snapshot to `accumulate_managed_agents_event`, the SDK's accumulator helper, and saves the result only when it is not `None`. The dictionary key is `event.event.id`, and `event.event.type` tells which kind of event is being previewed. `previews` is a dictionary of snapshots keyed by event ID.

```python
match event.type:
    case "event_start":
        snapshot = accumulate_managed_agents_event(None, event)
        if snapshot is not None:
            previews[event.event.id] = snapshot
        print(event.event.type, event.event.id)
```